**Q: Can someone paste a working curl command for creating a vault directly on Anthropic's API?**

This command creates a vault, the Managed Agents beta object that stores credentials for agents to use during sessions, on the Claude API:

```bash
curl https://api.anthropic.com/v1/vaults \
    -H 'Content-Type: application/json' \
    -H 'anthropic-version: 2026-10-21' \
    -H 'anthropic-beta: managed-agents-2026-04-01' \
    -H "Authorization: Bearer $ANTHROPIC_API_KEY" \
    -d '{
          "display_name": "Example vault",
          "metadata": {
            "environment": "production"
          }
        }'
```

Set `ANTHROPIC_API_KEY` first; the key travels as a bearer token in the `Authorization` header. Swap in your own `display_name` (required, 1 to 255 characters), and drop `metadata` if you don't need it. The reply is a `BetaManagedAgentsVault` object with a `vlt_...` ID. Claude Platform on AWS and Google Cloud (Anthropic managed) use different URLs and credentials.